Turning AWS credentials into a time-limited token that Claude Platform on AWS accepts as `Authorization: Bearer <token>` is the job of a token-generator library. The credentials come from the standard AWS provider chain, and the result is called a short-term API key. AWS publishes these libraries on GitHub for Java, JavaScript and Python developers, in the repositories `aws/token-generator-for-aws-external-anthropic-java`, `aws/token-generator-for-aws-external-anthropic-js` and `aws/token-generator-for-aws-external-anthropic-python`.